A developer who wants to see a multi-agent plan before it executes in Claude Managed Agents has to ask for that through instructions: tell the agent to describe the run it intends and hold off until you approve. The instruction is needed because writing the program and launching it happen within one agent turn. The platform places no approval step ahead of that launch, which begins a workflow run under the dynamic workflows beta.